Hundreds of audit rows scroll past in the terminal of a developer who maintains a used-car listing writer on the Claude Messages API. She wants to keep only the rows that mean an Anthropic employee opened one of the organization's prompts or responses, and she has been guessing with keyword searches.

The value to match is `anthropic_access`. Her rows come from the Activity Feed of the Compliance API, Claude Platform's audit interface. When Access Transparency is enabled for an organization, each human view of its retained data by an Anthropic employee writes one `anthropic_access` activity to that feed.

Two conditions limit what she will find. Access Transparency, which is offered to eligible customers, must be enabled. The viewed data must also be covered content, meaning prompt and response content sent through the Claude Messages API or Claude Code sessions, subject to the feature's exclusions.